Expect a wait at the terminal when deploying an MCP tunnel (Claude Platform research preview) with programmatic access, meaning credentials come through Workload Identity Federation. Helm blocks while the chart's setup component finishes its work as a pre-install hook Job, and on success it removes the Job without being asked. The command that triggers all of this is the chart's `helm install`, pinned to version 2.1.0:

```bash
helm install mcp-tunnel oci://us-docker.pkg.dev/anthropic-public-registry/charts/mcp-tunnel --version 2.1.0 --namespace mcp-tunnel --create-namespace -f values.yaml
```